**Routing alerts for failed workflow runs (Python)**

A platform team wants failures of dynamic workflow runs in Claude Managed Agents (beta) sent to the right queue. This function takes a `workflow_run.status_ended` event as a dictionary.

```python
def alert_queue(event):
    result = event["result"]
    if result["type"] != "error":
        return None
    kind = result["error"]["type"]
    if kind in ("timeout_error", "thread_limit_error"):
        return "run-size"
    if kind == "program_error":
        return "investigate"
    return "generic"  # unknown_error and any future value
```

**`run-size`.** `timeout_error` means the run's lifetime passed, and `thread_limit_error` means it went over its thread limit. Each names the limit involved.

**`generic`.** `unknown_error` bundles three situations: the server couldn't continue the run, the run went over one of the server's further limits on a workflow, or the session terminated on an unrecoverable error. Error types added later belong here as generic failures, and they still arrive with `result.type` equal to `"error"`.

**`investigate`.** The team first called this queue `workflow-bugs`, which assumed too much. `program_error` says the workflow failed, whether because its code failed, because it broke a workflow rule that is not a limit, or because it let a failure on a thread, or in creating one, end the run. That last path includes dependency trouble. If credentials, an MCP server or the model fail, `session.error` appears on the failing thread's stream. Should the thread then fail and the workflow let that end the run, the outcome is `program_error`, with no indication of which side caused it. Whoever picks up the alert checks the run's thread streams for `session.error`.

The team does not treat `session.error` as a run failure, since that event alone does not end a run.